A UX researcher designing a spoken companion app needs a sense of how long people keep talking to a voice AI before they hang up. Anthropic's case study on Hume AI gives usage figures for EVI, Hume's voice-to-voice platform integrated with Claude. According to the case study, users conducted over 1 million distinct conversations totaling nearly 2 million minutes of interaction time. An average conversation lasted 3 minutes, and many extended beyond 30 minutes. The researcher notes both the short average and the long sessions when planning her prototype, and records that the numbers are those the case study reported for Hume's platform.